**Keeping settings, documentation and prompt in one command file**

To hold its configuration, its documentation and its prompt in a single Markdown file, a Claude Code slash command can be stacked in a fixed order. At the top sits the YAML frontmatter. Under it, the documentation goes inside an HTML comment, between `<!--` and `-->`. Below the comment is the implementation, meaning the prompt content together with an explanation of what will happen, guidance through the steps and clear output. This three-layer order is the "Complete Command Template" in the documentation-patterns reference of the plugin-dev command-development skill.